**Avoiding data loss when moving to a Grid-wide Claude install**

Uninstalling the Claude app from a Slack workspace deletes the Claude data for that workspace. This matters to a Slack Org Owner or Org Admin who is setting up Claude Tag on Enterprise Grid and finds that a few workspaces installed the app independently. Clearing those out for a fresh start would destroy their data. The correct move is to keep each existing installation and go ahead with **Install to entire organization**.